**Blocking summary or background summary: how do I choose?**

*Our tutoring bot on the Claude API summarizes long sessions with on-demand compaction. Students see a spinner each time it happens. Is there a different pattern for this?*

Use background compaction, which people also call async compaction. It is in beta under `compact-2026-09-04`. In the regular compaction loop, your code asks Claude for a summary and waits for the compaction block (the returned summary) before doing anything else. The background pattern takes that request off the conversation's path: the student keeps getting answers based on the full history while the summary is written, and you swap the block in once it arrives. Choose it whenever the conversation shouldn't stop for its summary.